**Scheduled deployments: availability on AWS**

Scheduled deployments are part of Claude Managed Agents. On October 14, 2026 they became available on Claude Platform on AWS. That platform is listed separately from Claude in Amazon Bedrock among the places where Claude is offered, and the announcement of that date named Claude Platform on AWS only.